The maintainer of a chess-commentary tool on Claude Opus 4.6 keeps adjusting a number that limits how long the model deliberates, and wonders whether hand-tuning is the best approach. The Python request looks like this:

```python
client = anthropic.Anthropic()

client.messages.create(
    model="claude-opus-4-6",
    max_tokens=16000,
    thinking={"type": "enabled", "budget_tokens": 10000},
    messages=[{"role": "user", "content": "..."}],
)
```

This is extended thinking: the developer sets the thinking budget, using `thinking: {type: "enabled", budget_tokens: N}`. Here the budget is 10000 tokens and `max_tokens` is 16000.

The alternative in the Claude API is adaptive thinking, `thinking: {type: "adaptive"}`, where Claude determines when and how much to think. In Anthropic's evaluations, adaptive thinking reliably performs better than extended thinking. Claude Opus 4.6 supports it, and extended thinking is deprecated on that model though still accepted.